**How do I switch output styles in Claude Code? Also, my team's repo has a style with the same name as one in my home folder. Mine should win since it's personal, shouldn't it?**

The project's style wins. Output styles are sets of instructions that adjust how Claude works, and the ones in `~/.claude/output-styles/` are available in every project on your machine. When a project's `.claude/output-styles/` holds a style with the same name, however, Claude Code uses the project's version.

To select a style, built-in or custom, run `/output-style` or `/config` in a session, or set the `outputStyle` key in your settings.